To describe the market around a business for sale, a Confidential Information Memorandum addresses barriers to entry, regulation, competitors, trends and tailwinds, and market size and growth dynamics (TAM/SAM/SOM). To describe the business itself, it sets out the founding story and history, mission and value proposition, products and services, business model and revenue streams, and differentiators and competitive advantages. In the cim-builder skill of the anthropics/financial-services Investment Banking plugin, the first group forms the Industry Overview and the second forms the Company Overview.